The ip-legal `/clearance` skill, a first-pass trademark triage in Anthropic's claude-for-legal repository, labels what it produces in provisional mode, the run that uses generic defaults in place of a configured practice profile. Claude is told to tag the reviewer note and every finding block with `[PROVISIONAL]`, then append this message at the end:

> "That was a generic run against default assumptions. Run `/ip-legal:cold-start-interview` to get output calibrated to YOUR practice — your playbook, your jurisdiction, your risk appetite. 2 minutes."